**Q: We like our current executor model and don't want to touch it. Could we upgrade only the model giving advice? We also log the advice text for debugging, if that matters.**

You can, and the logging does matter. In the advisor tool (beta), the executor is the model that handles your request and the advisor is the model that advises it. To change only the advisor, set `model` in the advisor tool definition to `claude-fable-5-2`. Every executor model accepts Claude Fable 5.2 as its advisor, so your executor stays as it is.

The catch for your logs is that a Claude Fable 5.2 advisor returns its advice encrypted. Any code that reads the advice text needs a review against the advisor tool's result variants before you switch.